**My manager mentioned letting Anthropic see our Claude Code sessions. What would they actually do with them? I'm curious what good it does anyone.**

That sharing happens through the Development Partner Program, an optional arrangement in which eligible organizations let Anthropic use their Claude Code sessions to improve its services, including model training. Anthropic names three purposes for the shared data. It helps enhance Claude's coding capabilities across all users, so the gains aren't limited to the organizations that contribute. It lets Anthropic improve its models based on actual developer workflows. And it helps advance the field of AI-assisted coding more broadly.

Participation is voluntary, and accounts on a zero data retention agreement aren't eligible.